Task lifecycle, application state, the meaning of an application session, and event or subscription semantics are application-layer matters in the Model Context Protocol (MCP). So is the behavior of primitives like prompts, resources, tools, agents, tasks and events. None of this is transport work. Only when such a feature relies on how a binding or the message flow behaves does coordination come from the MCP Transports Working Group, whose charter lists the rest as out of scope.